Someone who wants to check an email, social media post, form submission or message before Claude in Chrome sends it on their behalf should not assume that an approval prompt will appear. Two things determine whether Claude pauses at buttons like "send," "publish," "post," or "submit": what the request says and which permission mode is active. The user should state the wish to review in the prompt itself, and consider changing the mode to Manually approve, which the classic side panel labels Ask before acting.